`--org`, `--state` and the schedule stay unchanged when you upgrade `axt-verify`, the verifier for the Access Transparency transparency log (beta):

```bash
axt-verify --org 25f6429a-3293-49bf-afed-cb312911554b \
  --state /var/lib/axt-verify/25f6429a-3293-49bf-afed-cb312911554b.state \
  run
```

A release that rebuilds the new leaf version, run on that state file, clears the version-related failures, and the append-only check resumes where the last run ended. Never give an earlier release a state file saved by a newer one: it reports every event waiting for a checkpoint as a failure. For rollback, use a copy taken before the newer release first ran.